The test suite is running, the user types a short question, and nothing comes back for minutes. That is ordinary tool handling on the Messages API: Claude, for instance Claude Sonnet 5, gets no results until the slow tool returns, including those of faster tools called alongside it, and it can't reply or do anything else. An application avoids the stall by answering the slow call right away and delivering the test outcome later, using the feature called async tools, which select Claude models support.